China's human genetic resources rules, CDE acceptances, consultations, announcements, regulations, guidance, product reviews and clinical trials (ChiCTR included) fall under an NMPA/CDE heading. The Japanese Pharmacopoeia, jRCT/UMIN trials, reviews and guidance fall under a heading for Japan's PMDA. Both collections are translated to English and searchable by Enterprise accounts, according to the Claude Marketplace listing of the Rhizome AI plugin.